**Self-test: true or false about thinking costs with Claude Opus 5.5**

These statements concern thinking on the Claude API, the reasoning Claude performs before it answers. Claude Opus 5.5 costs $4 per million input tokens and $20 per million output tokens in USD.

**1. For a 2,000-token prompt, 3,000 tokens of thinking and a 500-token answer, the answer is the most expensive part.**
False. The prompt is $0.008, the answer is $0.01, and the thinking is $0.06, the biggest item by far.

**2. After that request, the 3,000 thinking tokens never affect the bill again.**
False. They return as input on the following turn, together with the prompt and the answer.

**3. Thinking block clearing removes those blocks at no cost.**
False. Clearing does take thinking blocks out of earlier turns, but Claude loses the reasoning they held. The prompt cache also misses from the first cleared block onward.

**4. A lower effort level shrinks the thinking portion.**
True, with a warning. Claude Opus 5.5 thinks less often and more briefly at lower effort. Hard tasks can come out worse, so run your own prompts at several levels and compare.

**5. `max_tokens` restricts only the visible text.**
False. It is a hard limit on thinking plus text for one request. Too small a value cuts off the answer, and in a tool loop every request carries its own limit.

**6. With thinking active, the only system prompt involved is the one you wrote.**
False. The Claude API adds a system prompt that supports thinking whenever thinking is active.